**Which Claude models reject a thinking budget, and which merely discourage it?**

*We route across several models from one Ruby codebase, and I need the exact line.*

There are two groups for `budget_tokens`, the older extended-thinking budget parameter:

- **Removed:** Fable / Mythos 5, 5.1 and 5.2, Opus 4.7 and later, and Sonnet 5 and later. Sending it returns a 400.
- **Deprecated:** Opus 4.6 and Sonnet 4.6.

You don't need separate code paths for these two groups, since all of those models should use adaptive thinking. In the Anthropic Ruby SDK, pass this to `client.messages.create`:

```ruby
thinking: { type: "adaptive" }
```

The recommendation covers Fable / Mythos 5/5.1/5.2, Opus 4.6+ and Sonnet 4.6+.